Hoping for a safety net, the developer of a fashion-catalog assistant lists an older beta name next to the newest one, reasoning that the API will use whichever works. The request in Python looks like this, and it comes back with a 400 error:

```python
betas=["mcp-client-2025-11-20", "mcp-client-2026-11-21"]
```

The names belong to the MCP connector, the beta Messages API feature for calling remote Model Context Protocol (MCP) servers. Every `mcp-client` header selects a separate version of the connector. A request that pairs `mcp-client-2026-11-21` with any other `mcp-client` header is rejected with a 400 error.

Keep a single MCP name, one that your platform accepts, in the call to `client.beta.messages.create`:

```python
betas=["mcp-client-2026-11-21"]
```

Beta names for unrelated features can stay in the list.